An intern on a mobile team told Claude in Slack to remember that the team prefers short status updates. Encouraged, he then wrote, "Remember that you can use our payments repository," expecting the same trick to open the code.

Only the first request is the kind that channel memory handles. In Claude Tag, anyone in a channel can write to channel memory by telling Claude to remember, and members can shape how Claude responds in their channel that way. They can't change which credentials or repositories Claude has. That is bundle configuration, a bundle being the set of access applied to a channel, a workspace or all of Slack.

The intern's next step is to ask an Owner or a Claude Tag admin, the roles that choose where a bundle applies.